**"Tool search with embeddings" (Claude Cookbook)**

"Tool search with embeddings" is a Claude Cookbook recipe by Henry Keetay, published on November 24, 2025. It teaches developers to scale a Claude application to thousands of tools by using semantic embeddings for dynamic tool discovery. Dynamic discovery means that relevant tools are found on demand, according to the task at hand, and are not all sent to Claude at the start. The recipe is written in Python with the `anthropic` package, and its examples use the model `claude-sonnet-5-5`.